**Two ways to get domain knowledge into a skill**

A team may have a real task that it can complete alongside an agent, or it may already have a collection of project artifacts. Either one can become the basis of a skill, by extracting it from the hands-on work in the first case or synthesizing it from the artifacts in the second. Both methods serve the same principle for Agent Skills: effectiveness comes from real expertise, so domain-specific context has to enter the creation process.